**Q: Smallest working Python agent with the Claude Agent SDK?**

Import `query`, `ClaudeAgentOptions`, `AssistantMessage` and `ResultMessage` from `claude_agent_sdk`, iterate over `query` inside an async function, and launch that function with `asyncio.run(main())`. The agent below reviews a file named `utils.py` for crash bugs and fixes them. `allowed_tools` pre-approves the `Read` and `Glob` tools, and `permission_mode="acceptEdits"` auto-approves file edits. It needs Python 3.10+ and, for API key authentication, `ANTHROPIC_API_KEY` set in the shell that runs it.

```python
import asyncio
from claude_agent_sdk import query, ClaudeAgentOptions, AssistantMessage, ResultMessage


async def main():
    async for message in query(
        prompt="Review utils.py for bugs that would cause crashes. Fix any issues you find.",
        options=ClaudeAgentOptions(
            allowed_tools=["Read", "Glob"],
            permission_mode="acceptEdits",
        ),
    ):
        if isinstance(message, AssistantMessage):
            for block in message.content:
                if hasattr(block, "text"):
                    print(block.text)
                elif hasattr(block, "name"):
                    print(f"Tool: {block.name}")
        elif isinstance(message, ResultMessage):
            print(f"Done: {message.subtype}")


asyncio.run(main())
```